# Custom UI Mode in the Zoom Meeting SDK for Windows

The Zoom plugin is a partner-built Claude plugin in the GitHub repository anthropics/knowledge-work-plugins. Among its Zoom Meeting SDK (Windows) materials is a concepts page titled "Custom UI Architecture — How It Actually Works", which names the SDK Architecture Pattern page as its prerequisite. That page explains how work is divided between an application and the SDK when the application supplies its own meeting window.

In Custom UI mode, an app builds its own meeting window in place of the SDK's default meeting UI. The SDK draws video into that window with Direct3D (D3D), and the app stays in charge of layout, window management and every UI element.

The plugin's page rejects one description of this arrangement outright: "This is NOT 'HWND hijacking.'" An HWND is a window handle, and a WndProc is the procedure that handles a window's messages. The SDK does not take over either one belonging to the app. It creates child windows inside the app's parent window and renders into those through its own D3D pipeline, leaving the app's window and WndProc untouched.

The main child window comes from `CreateVideoContainer(hParentWnd, rc)`. The app never sees or manages this child HWND directly. The SDK owns its WndProc, binds a D3D11 swap chain to it, and composites all video onto one surface.

Because the SDK performs 100% of video drawing internally, the app does no video rendering at all. It writes no `WM_PAINT` handling for video, makes no GDI calls, and uses no `BitBlt`.